**Will the tutoring playbooks survive a model swap?**

A language tutoring app uses packaged lesson-planning instructions with `claude-opus-4-6`. The developer wants to try a Haiku model for quick drills and a Fable model for curriculum design, and needs to know whether the packages can come along.

These packages are Agent Skills, and the feature supports the following models:

* **Fable:** `claude-fable-5-2`, `claude-fable-5-1`, `claude-fable-5`
* **Mythos:** `claude-mythos-5-2`, `claude-mythos-5-1`, `claude-mythos-5`, `claude-mythos-preview`
* **Opus:** `claude-opus-5-6`, `claude-opus-5-5`, `claude-opus-5`, `claude-opus-4-8`, `claude-opus-4-7`, `claude-opus-4-6`, `claude-opus-4-5-20251101`
* **Sonnet:** `claude-sonnet-5-6`, `claude-sonnet-5-5`, `claude-sonnet-5`, `claude-sonnet-4-6`
* **Haiku:** `claude-haiku-5-5`, `claude-haiku-4-5-20251001`

The current model is on the list. So are `claude-haiku-5-5` for the drills and `claude-fable-5-2` for curriculum work, which means both experiments can use Agent Skills.